**Q: First time touching federation. How do I add an issuer for my organization with Go, and then see all the issuers we have?**

Use the beta service `client.Beta.Organization.Federation.Issuers` in the Anthropic Go SDK. A federation issuer is represented by the type `anthropic.BetaFederationIssuer`.

To create one, call `New` with an `anthropic.BetaOrganizationFederationIssuerNewParams`. It sends POST /v1/organizations/federation_issuers and returns `*anthropic.BetaFederationIssuer`. To list issuers, call `List` with an `anthropic.BetaOrganizationFederationIssuerListParams`. That sends GET to the same path and returns `*pagination.PageCursor[anthropic.BetaFederationIssuer]`. Both calls also return an error.

```go
// newParams: anthropic.BetaOrganizationFederationIssuerNewParams
issuer, err := client.Beta.Organization.Federation.Issuers.New(ctx, newParams)

// listParams: anthropic.BetaOrganizationFederationIssuerListParams
page, err := client.Beta.Organization.Federation.Issuers.List(ctx, listParams)
```